`mail.recipients`, `mail.from` and `mail.host` form the smallest email configuration that a self-hosted Claude Managed Agents server accepts. They say, in that order, who receives alerts, which address sends them and which SMTP server handles them. As soon as any `mail` value apart from `mail.password` is set, all three have to be present or the server doesn't start.

```yaml
mail:
  host: smtp.example.com
  from: cma-server@example.com
  recipients:
    - security@example.com
```